`DELETE /v1/organizations/rbac_groups/{rbac_group_id}/members/{user_id}` removes a member from an RBAC group in a Claude Enterprise organization. The path carries two identifiers: `rbac_group_id` for the group and `user_id` for the member. A typical use is an incident-responders group, whose custom role grants broader access during an incident. After the incident closes, this call takes the responder out of that group.

```
DELETE /v1/organizations/rbac_groups/{rbac_group_id}/members/{user_id}
```